Ingrid suspects that her Claude API requests are not using caching the way she intended. So far she has investigated by comparing request bodies side by side, and she would like to examine the matter from her terminal with Anthropic's command-line tool.

The feature to look at is cache diagnostics. The `ant` CLI added API support for the cache diagnostics beta in version 1.8.0, released on 2026-05-13, so builds up to 1.7.0 lack it. The beta label describes the feature at that time. Version 1.36.0, released on 2026-09-28, reported cache diagnostics as generally available (GA), with `diagnostics` on `Message` and `MessageCreateParams`. Ingrid therefore has two versions to remember: 1.8.0 was the first `ant` CLI release to support cache diagnostics, in beta, and 1.36.0 is the one to install for the GA form.